Sizing an output limit only for the visible reply leaves too little room once adaptive thinking is active, because Claude's self-directed reasoning spends tokens from the same allowance. On Claude Opus 5.6, for example, a long think can use up space that the answer needed, and the Claude API then reports `stop_reason: "max_tokens"`. Two remedies apply: a larger limit, or a lower `output_config.effort` level so that Claude thinks less. The limit itself is `max_tokens`, spelled `maxTokens` in Java and PHP and `MaxTokens` in C# and Go. In Python:

```python
client = anthropic.Anthropic()

client.messages.create(
    model="claude-opus-5-6",
    max_tokens=16000,  # covers thinking plus response text
    thinking={"type": "adaptive"},
    messages=[{"role": "user", "content": "..."}],
)
```